Lucía is a front-end developer adding a filter menu to her company's internal Claude usage dashboard. The product manager asked for an inference geography filter, and she wants the menu to offer only values that the Claude platform's beta organization Analytics API actually defines.

The relevant type is `BetaAnalyticsInferenceGeoFilter`, which takes one of three strings:

```
BetaAnalyticsInferenceGeoFilter = "global" or "not_available" or "us"
```

Her menu gets three options: `"global"`, `"not_available"` and `"us"`. She can display friendlier labels to colleagues, but the underlying values should stay exactly as written, all lowercase, with an underscore in `"not_available"`. No other region name belongs to this type, so a free-text box would let users enter values outside the three that it defines.